**Thinking block order under the prefix check**

The prefix check doesn't treat thinking blocks as content to compare, but it does verify their sequence. On models with preserved thinking, such as Claude Sonnet 5.5, every block you send, apart from the first, must have the same previous thinking block as when Claude produced it. The blocks you send must form an unbroken run. Leaving out the oldest blocks, the newest blocks, or all of them satisfies that. Leaving out one between two others breaks it.